Managing UDFs and stored procedures in a BigQuery dataset means calling `/projects/{p}/datasets/{d}/routines` (project `{p}`, dataset `{d}`) with GET or POST, and `/routines/{r}` with GET, PUT or DELETE for a single routine. BQML models live at `/projects/{p}/datasets/{d}/models`, which takes GET, while one model at `/models/{m}` takes GET, PATCH or DELETE. A table's row-level security policies come from `GET /projects/{p}/datasets/{d}/tables/{t}/rowAccessPolicies`. The bigquery plugin's bigquery-api skill in anthropics/claude-tag-plugins groups these REST endpoints under routines, models and policies.